Some experimental features and new model capabilities can be used on Claude Platform ahead of their arrival in the standard API. The mechanism for that early access is the beta header. To try the advisory token allowance for agentic loops known as task budgets, which select models support through the Messages API, a developer includes the beta header `task-budgets-2026-03-13` with the request.